A small-business owner who wants to know whether one CRM deal record is current can ask Claude "is this deal up to date," or say "clean up HubSpot" or "clean up Salesforce." When such a request concerns a specific deal, it triggers a deal cleanup checklist. That checklist belongs to the `crm-autopilot` skill, part of the small-business plugin that Anthropic publishes in the GitHub repository anthropics/knowledge-work-plugins.